**Comparison: Verifying and Removing a Zoom Video SDK BYOS Storage Location**

In the Zoom Video SDK, BYOS (Bring Your Own Storage) sends cloud recordings straight to an Amazon S3 bucket that has been added in the Zoom portal as a storage location. Zoom holds each recording's metadata, while the bucket holds the recording files. The BYOS guide in the partner-built Zoom plugin of Anthropic's knowledge-work-plugins repository describes several things an administrator can do with this setup, and their consequences differ.

**Verifying** is a troubleshooting step. The administrator clicks **Manage Storage**, then the **ellipsis** → **Verify**, and the check tests the region, bucket, and credentials. Region and bucket are the same two settings behind the "Bucket not found" error, which the guide attributes to a wrong region or name. That error is fixed by making sure the bucket name and region match exactly.

**Removing** takes two forms, and both have the same results:

| Action | Metadata | S3 files |
|---|---|---|
| Toggle BYOS off | Deleted from Recordings page | Unaffected |
| Delete storage location | Deleted from Recordings page | Unaffected |

The guide attaches a warning to both rows: the metadata is removed permanently, and re-adding the same storage location won't restore playback in the portal. An administrator who deletes a location and adds it back as a way to reset a faulty configuration would therefore keep the files in S3 but lose portal playback for those recordings.

Timing matters for deletion too. Among its best practices, the guide lists deleting during off-peak hours to avoid incomplete uploads.